A service-account file such as `service-account.json` can authenticate Python calls to Claude Models on Google Cloud (Anthropic managed). Load it with the scope `https://www.googleapis.com/auth/cloud-platform`. The service account also supplies the project if `project` isn't given, so a location and workspace ID complete the setup. The loaded object goes to the Anthropic SDK's `AnthropicGoogleCloud` client through `credentials=`:

```python
from google.oauth2 import service_account
from anthropic import AnthropicGoogleCloud

credentials = service_account.Credentials.from_service_account_file(
    "service-account.json",
    scopes=["https://www.googleapis.com/auth/cloud-platform"],
)

client = AnthropicGoogleCloud(
    location="us-central1",
    workspace_id="wrkspc_...",
    credentials=credentials,
    # project= is taken from the service account when omitted
)
```